**Look-alike names: telling the Anthropic Java SDK's cloud artifacts apart**

An artifact is a library that a Maven or Gradle build declares as a dependency. The Anthropic Java SDK has a core artifact, `anthropic-java`, and five cloud platform artifacts. Several names are easy to swap by accident, so they are sorted here by the mix-up they invite.

*`anthropic-java-aws` and `anthropic-java-bedrock`.* These are two distinct artifacts. Claude Platform on AWS is served by `anthropic-java-aws`. The Bedrock artifact is its own dependency, although it joins a build by the same procedure.

*`anthropic-java-google-cloud` and `anthropic-java-vertex`.* These, too, are distinct. For Claude Models on Google Cloud (Anthropic managed), the artifact is `anthropic-java-google-cloud`, and it is in beta. The Vertex artifact is separate and is likewise added by the same procedure.

*A cloud artifact and the core artifact.* One does not stand in for the other. Whichever platform you target, `anthropic-java` stays in the build and the platform's artifact goes next to it. That holds for the fifth artifact, `anthropic-java-foundry`, as well.

*The core version and the cloud version.* There should be no difference between them. When `anthropic-java` is declared at `3.24.0`, the cloud artifact beside it must say `3.24.0` too, and the beta `anthropic-java-google-cloud` is no exception to this rule.

*Anthropic packages and Google packages.* The class `GoogleCredentials` comes up alongside the cloud artifacts, which makes it tempting to search for it under `com.anthropic`. It belongs to `com.google.auth.oauth2`:

```java
import com.google.auth.oauth2.GoogleCredentials;
```